Midway through a run, an unfamiliar signed checkpoint can show up while you are checking individual Access Transparency events. Do not walk any audit path to its root hash yet. It needs the same treatment as the run's main checkpoint: an origin line comparison, signature verification, and a consistency proof that joins it to the history you keep. The place such a checkpoint arrives is the inclusion proof response of the beta transparency log, served by the Compliance API.